**Questions and answers: what Lyft did with its savings from Claude**

*How much did Lyft save by using Claude in customer support?*
Elyse Hovanesian, Lyft's Product Lead for AI in Support, put it at millions of dollars. Anthropic's case study of Lyft gives no more exact figure.

*Where did the money go?*
Hovanesian said Lyft reinvested it in upskilling its customer support agents, empowering them to concentrate on the more complex issues that require human care. The savings also went into programs like Lyft Silver.

*What is Lyft Silver?*
Lyft Silver is a service for older riders. It pairs a simplified app experience with dedicated one-on-one human support, which includes high-touch onboarding from trained agents and a direct phone line. Before Claude, routine tickets would have consumed the resources such a program needs.

*How did the agent's job change?*
Agents now work with one customer at a time instead of juggling multiple chats. That gives them room to understand the full context of an issue, think critically about solutions and anticipate what else the customer might need. The case study reports that agents say they can see a real career path at Lyft.

*What does Lyft expect next?*
The company sees Claude handling increasingly complex issues, with human agents remaining focused on those that need empathy and understanding. It is aiming for a support experience that feels personal with either an AI or a human on the other end.